**Getting EFS alerts into a ticketing or on-call tool**

To have a ticketing or on-call tool hear about Safety Cases and Safety Notices, a platform serving Claude on Google Cloud with Enterprise Frontier Safeguards (EFS, beta) has to create a Pub/Sub subscription for that tool. Bucket notifications supply the messages: one is sent whenever a file is added or updated under a watched prefix, `review-cases/` or `review-notices/`, in the platform's Cloud Storage bucket. The topic to subscribe to is `efs-cases`.